**`cli_plugin_exec_policy_updated` (Claude Compliance API)**

`cli_plugin_exec_policy_updated` is an activity type in the feed at `GET /v1/compliance/activities`. It records that an admin set or cleared the per-op permission ceiling for a plugin CLI. Five string fields say what the policy applies to:

- `cli_name`: the CLI name as declared by the plugin manifest
- `marketplace_id`: the marketplace that owns the plugin
- `plugin_id`: the plugin ID resolved from the URL
- `plugin_name`: the plugin's name within its marketplace
- `op_name`: the op name, or `'*'` for the per-CLI default